`AsAny()` and `JSON.Input.Raw()` work as a pair in the Anthropic Go SDK. Each item in `resp.Content` is a `ContentBlockUnion`, a flattened struct, and `block.AsAny().(type)` type-switches on its variants. Inside the `anthropic.ToolUseBlock` case, `variant.JSON.Input.Raw()` gives the tool call's input as a raw JSON string for `json.Unmarshal`. Note that `block.Input` is a `json.RawMessage`, not the parsed value.

```go
switch variant := block.AsAny().(type) {
case anthropic.ToolUseBlock:
    var in struct {
        City string `json:"city"`
    }
    if err := json.Unmarshal([]byte(variant.JSON.Input.Raw()), &in); err != nil {
        log.Fatal(err)
    }
    fmt.Println(in.City)
}
```